# How to receive one participant's video in Zoom RTMS

This how-to follows the RTMS troubleshooting guide in the partner-built Zoom plugin, part of Anthropic's knowledge-work-plugins repository. RTMS delivers audio, video and other media to an app over WebSockets, with a signaling socket for control messages and a media socket for data.

A common surprise is that `PARTICIPANT_VIDEO_ON` arrives and no frames follow. That event and its partner `PARTICIPANT_VIDEO_OFF` announce only whose camera is available at the moment. The data socket is not switched to that person automatically, so the app has to ask for the stream.

1. Open the video media socket with `VIDEO_SINGLE_INDIVIDUAL_STREAM`.
2. Handle `PARTICIPANT_VIDEO_ON` and `PARTICIPANT_VIDEO_OFF`.
3. Pick a single `user_id`.
4. Send `VIDEO_SUBSCRIPTION_REQ`.
5. Wait for `VIDEO_SUBSCRIPTION_RESP`.

One participant stream is supported at a time. A second subscription does not add a stream, because it overrides the earlier one.

Apps that use the RTMS SDK should also watch the order of configuration calls. The guide describes an SDK bug in which video parameters set after audio parameters are ignored. Its workaround puts video first and joins last:

```javascript
client.setVideoParams({ codec: 7, fps: 25 });
client.setAudioParams({ codec: 4, sampleRate: 3 });
client.join(payload);
```

When processing is finished, the stream otherwise stays open until external stop events arrive. The backend can end it gracefully by sending `STREAM_CLOSE_REQ` on the signaling socket:

```javascript
signalingWs.send(JSON.stringify({
  msg_type: 21, // STREAM_CLOSE_REQ
  rtms_stream_id: streamId
}));
```

The reply, `STREAM_CLOSE_RESP`, counts as the acknowledgement, after which the app carries on with its local cleanup.